**Following a subscription's history in the compliance feed**

A cancellation set for the end of the billing period appears in the Claude Compliance API activity feed as `subscription_cancellation_scheduled`, and reversing it appears as `subscription_resumed`. A new Team or Enterprise subscription is `subscription_started`; moving up a plan, for example from Team to Enterprise, is `subscription_upgraded`; a renewal is `subscription_renewed`. Seat changes have three names: `subscription_quantity_updated` when the contracted seat quantity changes, `seat_tiers_purchased` when seat tiers are bought or upgraded, and `seat_tier_changes_cancelled` when scheduled seat tier downgrades are called off. `GET /v1/compliance/activities` lists them.

```
GET /v1/compliance/activities?activity_types[]=subscription_cancellation_scheduled&activity_types[]=subscription_resumed
```